**Q: What goes at the bottom of each answer from Anthropic's analytics agent?**

A provenance footer, which records where the answer came from. Anthropic's warehouse skill skeleton, published June 3, 2026, requires Claude to end every answer with one, in this template:

```
> **Source:** [semantic layer | governed table | raw exploration] ·
> **Confidence:** [tier] · **Reviewed:** [reviewer ✓, round N] ·
> **Freshness:** [max date in the data] · **Owner:** [owning team]
```

The five fields are Source (semantic layer, governed table or raw exploration), Confidence (a tier), Reviewed (the reviewer and round number), Freshness (the max date in the data) and Owner (the owning team). Anthropic says a footer doesn't make an answer more correct, but helps the consumer judge how far to trust it.